The `disableAutoMode` setting in Claude Code, which removes the auto permission mode, is not a Boolean. Its value is the string `"disable"`, and it is unset by default. The top-level form looks like this:

```json
{
  "disableAutoMode": "disable"
}
```

Claude Code also accepts the key nested inside the `permissions` object, where its full name is `permissions.disableAutoMode`.